While preparing a multi-year plan, a board member at a community organization asks whether any comparable nonprofit has written an AI tool into its formal strategy or whether it usually stays an informal habit among staff. YMCA South Australia is one that has. Anthropic's case study reports that Claude is formally embedded in the organization's FY27–30 organizational strategy, and that this strategy includes a more integrated data foundation.

The data element connects to a problem the case study describes. YMCA South Australia runs more than 65 locations, each generating its own membership, attendance, financial, and program data, and comparing performance across multiple databases and thousands of records was challenging. Claude's place in the FY27–30 strategy followed a phased path that began with one team member using it personally and continued with an organizational rollout on Claude for Nonprofits.